At month's end, a copywriter named Oliver suspects he worked more than he charged. Short revision rounds and quick calls were never written down, and he cannot say which hours have already been billed.

Time tracking in the Bonsai plugin for Claude handles both halves of the problem. Oliver can log hours to a project or to a task, and he can see what is still unbilled. Bonsai's claim for the feature is that every billable hour is recorded, so none go unpaid. After finishing a revision, he can tell Claude something like Bonsai's example, "Log 2 hours on the Acme project." The plugin lists a `create_time_entry` tool, and its invoices feature lets him bill the time he has tracked.